While designing a table to track the skills her company backs up each night, database engineer Hana looked at a few identifiers, saw that they had the same length and planned a fixed-width column plus a pattern check.

That design is fragile. In the Claude API's Download Skill Version Content endpoint (beta), `GET /v1/skills/{skill_id}/versions/{version}/content`, the `skill_id` path parameter is a string that uniquely identifies the skill. Anthropic states that the format and length of these IDs may change over time. A pattern check or width limit built from today's values could therefore reject valid identifiers later.

Hana switches to a variable-length text column, drops the pattern check and passes each stored `skill_id` into the URL unchanged when her job downloads a skill version's zip archive.